Aura Intelligence selected Claude in Amazon Bedrock after evaluating multiple AI models. Anthropic's case study gives the reasons as superior accuracy and contextual understanding. Setareh Lotfi, technical leader at the workforce analytics company, described the comparison this way: "We ran four different models across competitors, and with Claude we had close to 94% accuracy."